**Comparison: two channels, one deleted and one switched off in Claude Tag**

Suppose `#design` and `#support` sit in the same Slack workspace, whose Claude Tag `enabled` setting is `true`. An administrator of a Claude Enterprise organization, using the beta Claude Tag API, wants Claude silent in both. In `#design` they set the channel's `enabled` to `false` and stop. In `#support` they do the same and then remove the channel.

| | `#design` (turned off) | `#support` (removed) |
|---|---|---|
| Own settings | Kept | None |
| On/off value comes from | The channel | Inheritance, here the workspace |
| Next mention of Claude | Claude stays out | Claude answers |
| Old `slch_` ID | Unchanged | Requests return `404` |

For `#support`, the API had confirmed the removal with a JSON object whose `type` was `slack_channel_deleted` and whose `slack_channel_id` and `id` both held the channel's ID. The next mention then set the channel up again with a new ID, no settings of its own, and none of the deleted memory. Had the inherited value been off, Claude would have stayed off, because removal never alters that value.

The outcome was predictable. Calling List Slack Workspaces with `include_inherited` set to `true` (`includeInherited` in Java and PHP, `IncludeInherited` in C# and Go) would have shown the workspace's `enabled` (`Enabled` in C# and Go) as `true`, the signal to keep the channel. That check is not enough for channels shared across an Enterprise Grid. To keep Claude out of a channel, turn it off in the channel's settings, as in `#design`.